Before handing an agent a large dataset, compare its size with two ceilings: files on disk can use up to 10 GB of space, and memory reaches up to 8 GB. Any native software the task involves runs on an amd64 (x86_64) Linux system, specifically Ubuntu 24.04 LTS. Those figures are the specifications of the cloud sandbox in Claude Managed Agents (beta), meaning the Anthropic-managed container that `cloud` environments use.